# Briefing: Guardrails for Zoom Meeting SDK Apps on macOS

**Subject.** The macOS Join/Start Pattern is an example in the Meeting SDK skill of the Zoom plugin, which sits under `partner-built/zoom-plugin` in Anthropic's knowledge-work-plugins GitHub repository. The example sets out an attendee flow for joining a meeting and a host flow for starting one, then closes with three guardrails. This briefing covers those three.

**The SDK secret.** The first guardrail reads "Keep SDK secret off client." The client here is the macOS app. Both flows are consistent with the rule, since the attendee's join and the host's start each use a signature that the backend provides.

**Delegate callbacks.** The second guardrail reads "Validate delegate callbacks under both default and custom UI." Delegates are the handlers through which the app receives the SDK's callbacks. The plugin names two interfaces, the default UI and a custom UI, and asks for validation under each.

**Leaving and ending.** The third guardrail reads "Explicitly handle leave/end transitions for cleanup." It names two transitions, leaving a meeting and ending one, and gives cleanup as the purpose of handling them.

**Questions for a code review.** The guardrails translate into three checks:

- Is the SDK secret absent from the macOS client, with signatures coming from the backend?
- Were delegate callbacks validated under the default UI and also under a custom UI?
- Does the app handle both the leave transition and the end transition explicitly, with cleanup?